Six contributors from different companies have been meeting informally about a gap in the Model Context Protocol (MCP). Their organizer, Sven, has one Core Maintainer's backing and thinks that is enough to make the group official.

It falls short of the rule in SEP-2149, the MCP governance proposal created on 2025-01-15 and now Final. A Working Group (which produces deliverables) or an Interest Group (which hosts discussion), together with its leadership, must be sponsored by at least two Core Maintainers or by one Lead Maintainer. Core Maintainer and Lead Maintainer are org-wide roles on the MCP Contributor Ladder, defined in SEP-2148. Sven has two options: find a second Core Maintainer, or secure a single Lead Maintainer. The sponsorship has to cover the proposed leaders as well as the group. SEP-2149 is preserved as a historical record, so the current MCP specification and changelog are authoritative.